**Someone adds a new trusted certificate to our tunnel overnight. How would we find out in the morning?**

Only by looking, or through alerts you built yourself. When the certificate authorities (CAs) of a Claude Enterprise MCP tunnel change, Anthropic doesn't send an email, so spotting a CA that you didn't add is up to your organization.

The addition is visible in two places. One is the tunnel's page under **Organization settings > Tunnels** (https://claude.ai/admin-settings/tunnels). The other is the Compliance API, provided it's turned on, where the activity is `tunnel_certificate_added`.

Keep in mind how those records arrive: both reach you through Anthropic's content delivery network (CDN). A compromised CDN is among the threats that remain, since it can steal both tunnel tokens in transit and add its own CA.